**My manager filed the "time matters" prompt next to prompt caching as a free saving. Is that the right bucket?**

It belongs with the tradeoffs, because it costs quality. The technique adds a sentence telling the agent that time matters, plus a running clock such as `[elapsed 252s]` before every request.

Anthropic tested it on DRACO, a benchmark of 100 deep-research tasks scored from 0 to 100 against expert-written rubrics. A single Claude Opus 5.5 agent at `medium` effort on the Claude API took 47% less time at a 60% lower cost on the typical task, and its average cost fell from $1.13 USD to $0.44 USD per task. Its score dropped 4.1 points, with a 95% interval of 2.9 to 5.2 points lower. That interval excludes zero.